After running `/init` in Claude Code, a team lead at a warehouse-software company liked the resulting `CLAUDE.md` so much that he began copying in the onboarding guide, design history, and long explanations of each service. The file now scrolls on for pages, and it needs trimming.

`CLAUDE.md` is the project file that Claude writes when `/init` runs, and every future Claude Code session in that repository starts from it automatically. It should be kept under two screens long, because it is a cheat sheet, not documentation. What belongs in it are the build commands, the architecture, and conventions such as "we use pnpm, not npm." When a task needs one of his longer documents, he can type `@` and its file path in the prompt, and Claude pulls that file into context.